# Questions and Answers: Cost and Scheduling of Claude Prompt Cache Pre-Warming

*Pre-warming* on the Claude API means sending a `max_tokens: 0` request so that a shared prompt prefix is cached before users arrive.

**Is a `max_tokens: 0` request free?**
No. Zero output tokens are billed, but the cache write is charged as usual on `cache_creation_input_tokens`.

**The response came back empty. Did it fail?**
An empty response is the expected result. The API returns right away with `content: []` and `stop_reason: "max_tokens"`, and the `usage` block is filled in.

**What does the charge buy?**
It buys a lower time to first token on the next real request. That purchase makes sense only if three things are true together. First-request latency must be visible to users, as in chat, voice or other interactive use. The shared prefix must be big enough for a cold write to be noticeably slow. There must also be a slot before traffic, such as app startup, worker boot, post-deploy or the opening of a scheduled window. A background job fails the first test.

**Our service gets a request every minute. Should a timer re-warm the cache?**
No. Requests arriving more often than every 5 minutes keep the entry warm. With continuous traffic, meaning requests spaced no further apart than the entry's time to live (TTL), the first real request writes the cache and the rest hit it. A separate warm call there only adds a write.

**What about bursts separated by long quiet periods?**
Gaps longer than the TTL are the one case for scheduled re-warms. One option is to re-warm just before the TTL runs out. The other is `ttl: "1h"` with less frequent re-warms.